The Slack × Claude Managed Agents app changed its Anthropic webhook route when it moved from claude-cookbooks to claude-quickstarts. The app is an example for Claude Managed Agents, Anthropic's hosted runtime for stateful, tool-using agents. Its old and new routes are:

```
old: /cma-webhook
new: /managed-agents/webhook
```

Anyone who set up the old version must update the endpoint URL in Claude Console → Manage → Webhooks so that it uses the new route.